Cross-app mode in the Claude for Microsoft 365 add-ins, where Claude reads from one open file and changes another, covers several common tasks among Excel, PowerPoint, and Word. Claude can pull numbers from an Excel model into a PowerPoint slide or a Word memo, update a PowerPoint chart with the latest Excel figures, and populate a spreadsheet from a presentation's content. It can also summarize a Word document into slides or draft a Word memo from data in an Excel workbook.